**Q: I'm writing one handler for all the repo-related failures in Managed Agents sessions. Which fields can I count on, and will I always know which repository failed?**

The beta Managed Agents API has five repository error types on `session.error` events: `repository_authentication_error`, `repository_forbidden_error`, `repository_not_found_error`, `repository_checkout_error` and `repository_clone_error`. All five carry `message`, `retry_status` and `repository_url`, so a shared handler can read those fields and branch on `type`.

You won't always get a URL, because `repository_url` is typed as string or null. On `repository_authentication_error`, it holds the URL of the repository that could not be cloned and is null when the repository could not be identified. Check for null before logging or parsing the value.